`api/agent_config.py` in the retail example of Anthropic's anthropics/commerce-agents repository holds the two agent configs, one for the storefront and one for the merchant portal. Analysis is turned on in this example. Two settings adjust it: `MERCHANT_ANALYSIS_CODE_EXECUTION=1` adds the hosted sandbox, and `MERCHANT_ANALYSIS_MODEL` overrides the model used by the analysis delegate.